Months ago a sales coordinator set Claude to produce a recurring pipeline summary in Cowork, then moved to other duties and forgot about it. Her administrator spots steady usage and looks for a switch to stop abandoned jobs. On Claude Enterprise, an agentic task, one where Claude takes many steps on its own, keeps drawing from the organization-wide consumption pool once started and left running, even if its owner no longer manages it. Cowork scheduled tasks keep consuming on their cadence whether or not anyone is watching. There is no dedicated admin control for this today, so the fix is a member habit. The coordinator should scope each task, point it at the files that matter, and regularly review her scheduled tasks, deleting the ones she no longer needs.